# How to Restrict Outbound Access for a Managed Agents Cloud Environment

This procedure is for Claude Managed Agents, a beta feature enabled with the header `managed-agents-2026-04-01`. Its goal is to narrow the routes by which data or credentials can reach outside hosts.

**1. Limit the network.** With an open network, data can leave: one `bash` command in the sandbox is enough to post a file to an outside host. Use a `limited` environment and allow only the hosts the task needs.

**2. Set the `web_fetch` domain list.** This list is the second control against data getting out. The tool also has a built-in restriction, because it opens only URLs that have already appeared in the session. Treat that restriction as an addition to the domain list.

**3. Store credentials in a vault.** A vault secret is held outside the sandbox, and the two credential types are bounded differently:

| Credential type | Inside the sandbox | Limited by |
| --- | --- | --- |
| MCP credential | Never enters | The MCP server URL it is for |
| Environment variable credential | Code sees a placeholder | The hosts the credential allows, its injection location, and the environment's allowed hosts |

**4. Review the hosts in both places.** For an environment variable credential, look at the credential's own hosts and at the environment's allowed hosts, since both apply.

**5. Ask what remains possible on each allowed host.** These limits do not replace each other. Restricting the environment's hosts does not prevent the agent from using a credential on a host that you allowed. For every entry on the list, write down which credential works there and which risky actions should require an approval.